A head of marketing at a software firm has three audiences waiting on results: her team on Monday morning, department stakeholders at month's end, and the leadership group four times a year. Sending all of them the same document has not worked.

The performance-report skill in Anthropic's marketing plugin, invoked as `/performance-report`, offers a separate template for each reporting cadence. The weekly marketing report is a quick-scan format for team standups. The monthly marketing report is the standard stakeholder report. The Quarterly Business Review (QBR) is a strategic review for leadership.

The plugin lives in the GitHub repository anthropics/knowledge-work-plugins. It is designed primarily for Cowork, Anthropic's agentic desktop application, and also works in Claude Code. It installs with:

```bash
claude plugin marketplace add anthropics/knowledge-work-plugins
claude plugin install marketing@knowledge-work-plugins
```